**Changing or removing a telemetry destination in the Claude API**

An organization may need to alter a telemetry destination (an OpenTelemetry destination it registered with the Claude API) after creating it. New settings, a different state, or different workspace coverage are all applied through the update endpoint, which uses `POST`:

```
POST /v1/organizations/telemetry_destinations/{destination_id}
```

Removing the destination altogether, together with its workspace list, is the job of the delete endpoint at the same address:

```
DELETE /v1/organizations/telemetry_destinations/{destination_id}
```